An engineer at a customer of a secrets-scanning service forwards the Anthropic link to her organization's owner on Friday afternoon. The owner opens it on Monday and gets nowhere.

The forwarded address was a Claude Platform enrollment link, which lets an admin or owner connect the customer's user profile to their Anthropic organization. It works until its `expires_at` time, about an hour after the service created it. If the link expires before an admin or owner opens it and logs in, the Verification Portal shows **This invitation has expired** and tells them to ask the platform for a new one. That request lands with the service's developers, so they need an easy way to answer it. They create another link for the same user profile, since each call returns a fresh one, at a time when the owner is ready.